**Setup for the "Automatic context compaction" recipe**

The Claude Cookbook recipe "Automatic context compaction" (November 24, 2025) starts by installing the Anthropic Python SDK and `python-dotenv`:

```
%pip install -qU anthropic python-dotenv
```

The API key goes in a `.env` file as `ANTHROPIC_API_KEY=your_key_here`. The code then loads that file, picks the model and creates the client. Python 3.11 or higher and SDK 0.74.1 or later are required.

```python
from dotenv import load_dotenv
load_dotenv()
MODEL = "claude-sonnet-4-6"

import anthropic
client = anthropic.Anthropic()
```